A script calling the Claude Tag API (a beta for Claude Enterprise organizations) switches Claude off in a channel. Later, a person opens claude.ai and switches Claude back on. One possible outcome is that the edit sticks until the script next writes that value. The other is that claude.ai rejects the edit. The difference is Claude Tag read-only mode: off produces the first result, and on produces the second.